To rename its booking assistant, a climbing gym's developer downloads the entire configuration, changes one line and sends everything back. She also wants to wipe a blurb that no longer applies, and she isn't sure whether fields left out of the request will be erased.

They won't. On an agent update in Claude Managed Agents (`POST /v1/agents/{id}`), omitted fields are preserved. The scalar fields `model`, `system`, `name` and `description` are replaced when supplied. Her request needs only two keys:

```
POST /v1/agents/{id}

{"name": "Climbing Class Booker", "description": null}
```

The `name` is replaced, the `description` is cleared, and the model, system prompt and tools stay as stored. Clearing with `null` works for two of the four scalar fields: `system` and `description`. The `model` and `name` fields can be given new values but cannot be cleared.